**Q: How do the risks I listed during demand intake come back when I run `/demand-draft`?**

They feed the first three items of the pre-draft gate, the checklist that the `demand-draft` skill in Anthropic's litigation-legal plugin runs before drafting. Item 1, the privilege filter, shows the intake's privilege-filter list and asks for confirmation that none of it will appear in the draft. Item 2, admission risk, lists the intake's admission risks and asks, per item, whether the phrasing is controlled or removed. Item 3, accord-and-satisfaction, shows any risk the intake flagged and asks whether the demand inadvertently satisfies or accepts a separate claim. Each is answered yes or no.